**What was new in `text_editor_20250124`?**

*An older project of ours uses `text_editor_20250124` as Claude's file editing tool. I figured it added commands over the 2024 version. Which ones?*

None were added. `text_editor_20250124` is a version of the text editor tool optimized for Claude Sonnet 3.7, and its capabilities are identical to those of the version before it, `text_editor_20241022`. Both cover `view`, `create`, `str_replace`, `insert` and `undo_edit`.

One detail can confuse people reading the tool's history: the change log entry for `text_editor_20250124` is dated March 13, 2025. That entry marks the introduction of standalone documentation for the text editor tool. The command set changed with the next version, `text_editor_20250429` for Claude 4, which dropped `undo_edit`.